**Q: I use AI at several points while making a short film, and I can't tell where it helps and where it hurts. How do I sort that out?**

Set standards for the individual steps. In Claude Academy's "AI Fluency for Creative Work" course, a creative practice has three layers (Product, Process, and Performance), and Process covers how you make the work. Process standards live at the step level, and that placement is what lets you judge whether AI at a given step served the work or undermined it. For your film, describe the steps you actually follow, write an explicit standard for each one, and evaluate what AI contributed at a step against the standard for that step.